**All I have is an organization-level Developer API key. Is that enough to reach a tunneled MCP server through the Messages API?**

It is enough once you set the `anthropic-workspace-id` header to the workspace where the tunnel was created. With MCP tunnels on Claude Platform (research preview), the Messages API request must be made in that workspace. Three other credentials are accepted: a Developer API key scoped to that workspace, a CLI sign-in token for that workspace, and a Workload Identity Federation token for that workspace with the `workspace:inference` or `workspace:developer` scope. Watch the scope on federated tokens, because `workspace:manage_tunnels`, the scope used for programmatic tunnel setup, does not grant access to the Messages API.